With customer-managed encryption keys (CMEK), Claude Enterprise indexes chats and project files for search under your organization's key when they are added or updated after that key takes effect. The moment that counts is when the key takes effect, which is up to a day after you add it. Both kinds of change qualify: a newly added project file and an update to an older chat.